A children's book author, Wen, keeps a one-line verdict on each AI tool he tries: "saves time" or "doesn't." The notes never help him decide anything. The Production Lens Audit, an exercise from Claude Academy's AI Fluency for Creative Work course, replaces that habit with a finer map. Having split one real project into stages and named each stage's Time, Effort and Resources, Wen takes one specific AI tool and goes through the project stage by stage. At every stage he records four things: what the tool lowers, what it raises, what it shifts, and what it introduces. The four categories reflect the course's point that technology rarely just reduces the costs of creative work and usually rearranges them.